**curl example for List Compliance Role Permissions**

The List Compliance Role Permissions endpoint of the Claude API can be called from a shell with curl. The example fills the path from the variables `$ORG_UUID` (the organization UUID) and `$ROLE_ID` (the role ID), sets `anthropic-version` to `2026-10-21`, and sends the compliance API key as a Bearer token in the `Authorization` header:

```bash
curl https://api.anthropic.com/v1/compliance/organizations/$ORG_UUID/roles/$ROLE_ID/permissions \
    -H 'anthropic-version: 2026-10-21' \
    -H "Authorization: Bearer $ANTHROPIC_COMPLIANCE_API_KEY"
```